Thirty turns into drafting a grant application, a nonprofit's writing assistant learns that the funder has cut the narrative to 800 words. Its developer sees two poor options: rewrite the system prompt and lose the cached conversation, or slip the limit into the writer's message, where it counts as ordinary user text.

The Messages API offers a third. A mid-conversation system message is an entry with `"role": "system"` added at the end of `messages`:

```json
{"role": "system", "content": "The funder's limit is now 800 words for the narrative."}
```

Claude Opus 5.6, one of the supported models, applies it with operator-level priority, as a system instruction. Nothing before it has changed, so the existing prompt cache entry still matches and the appended message alone is processed as fresh input. Editing the top-level `system` field would have caused a cache miss for the history after it.